Automatic language detection lets Claude identify the target language without being told. The capability doesn't make explicit instructions redundant, because reliability improves when the prompt states both the input language and the output language. A prompt for summarizing customer emails might read: "The emails are written in Arabic. Write each summary in English." This names both sides so that neither is left to detection.